**Q: To attach a Terraform-managed memory store to a session, I use the `id` attribute from `anthropic_beta_memory_store`, correct?**

Correct. In the Anthropic Terraform provider, `id` is a read-only String holding the memory store's unique ID, which has the form `memstore_...`. That ID is what you use to attach the store to a session. A memory store is a named container for agent memories, and attaching it via the session's `resources[]` mounts it as a directory that the agent can read and write. The `id` is unique, whereas the store's `name` doesn't have to be unique in a workspace.